"Architecting for model step-changes" was a session at Code with Claude, held as a fireside conversation between Guillermo Rauch of Vercel and Angela Jiang of Anthropic. Its subject was the way Vercel architects for step-changes in models. The session description names three threads for the discussion: the bets that paid off, the bets that didn't, and what becoming an "agent-pilled company" actually looks like inside a frontier platform team. The session's page on claude.com offers a recording to watch.